Contributors to the pyvar codebase (github.com/fibtecltd/pyvar) who want to understand how its API gateway is put together have a set of architecture notes meant for them. These explain the construction of the gateway, including the FastAPI routers and route conventions and the request models built with Pydantic v2. The notes are delivered as a skill named pyvar-arch-api-gateway, the single skill in the Claude marketplace plugin Pyvar Arch API Gateway.